The `create` method under `client.beta.organization.claude_tag.bundles.credentials` takes the Bundle ID as its first positional argument in the Python SDK, followed by the credential's fields as keyword arguments. It calls the Claude Tag API (beta, Claude Enterprise organizations only) and returns the new credential, whose ID is in `credential.id`. This call adds a Google service account key:

```python
from pathlib import Path
import anthropic

client = anthropic.Anthropic()

credential = client.beta.organization.claude_tag.bundles.credentials.create(
    "capp_011CZkZjLP1cWxj5EtMmdgbq",
    display_name="Cloud Storage reports",
    allowed_hosts=["storage.googleapis.com"],
    auth={
        "type": "gcp_service_account_key",
        "key": Path("service-account-key.json").read_text(),
        "scope": "https://www.googleapis.com/auth/devstorage.read_only",
    },
)

print(credential.id)
```